**I want Claude to remember things between conversations over the Claude API. What do I actually have to build?**

The memory tool does this, and setup has two parts. First, put the tool's entry in the `tools` array of your request:

```json
{"type": "memory_20250818", "name": "memory"}
```

Second, write a handler in your own application for each memory command. The tool is client-side: Claude asks for file operations, such as viewing a file under `/memories`, and your code carries them out against storage you control.

The handler has one mandatory security duty, called path traversal protection: any request whose path falls outside `/memories` must be rejected. The memory tool works with all Claude 4 and later models.